**"Server overloaded" errors hit us at busy hours on the Claude API. Is there a tier that jumps the queue?**

There is one, but you can use it only if your organization already has a capacity commitment. The Claude API handles Priority Tier requests ahead of all other requests, and that prioritization helps minimize "server overloaded" errors, peak times included. It reduces them; it is not a promise that they vanish. Priority Tier commitments are no longer available for purchase, and service tiers are legacy, so an organization without a commitment stays on the standard tier's best-effort availability. Existing holders keep Priority Tier through their contract end date. For guaranteed capacity, contact Anthropic sales.